**Case study: a property listing assistant that mixes photos, a floor plan and a brochure**

An estate agency wants Claude to draft a listing from three files. The floor plan is a PNG on disk, the street photo is online, and the brochure was uploaded earlier and has a file ID. The agency's service uses the Anthropic Rust SDK, which is in beta. Imports are omitted below.

```rust
let plan = tokio::fs::read("floor-plan.png").await?;
let question = MessageParam::user([
    ImageBlockParam::from_bytes(plan, Base64ImageSourceMediaType::Png).into(),
    ImageBlockParam::from_url("https://example.com/photo.jpg").into(),
    DocumentBlockParam::from_file_id("file_abc123").into(),
    ContentBlockParam::text("Draft a listing from these files."),
]);

let params = MessageCreateParams::builder()
    .model(Model::ClaudeOpus5_6)
    .max_tokens(1024)
    .messages([question])
    .build();
let reply = client.messages().create(&params).await?;
println!("{}", reply.text());

let params = params
    .add_message(reply)
    .add_message(MessageParam::user("Shorten it to two sentences."));
let reply = client.messages().create(&params).await?;
```

The floor plan is read into memory and passed to `from_bytes()`, whose second argument names the media type. `from_base64()` needs that same second argument, whereas `from_url()` needs nothing beyond the address. The brochure is referenced by ID through `from_file_id()`. Bytes, a URL, base64 data and an uploaded file are all possible origins for both images and documents.

Both forms of `MessageParam::user()` appear here. The opening message is an array, where the image and document values take `.into()` to stand next to the text block. The follow-up is a bare string.

The service lends the parameters to `create()` as `&params` because it needs them again; passing them by value is the other accepted form. `add_message()` then takes Claude's reply with no conversion, followed by the agent's next request, and a second `create(&params)` continues the conversation.